Throwaway data is the only kind to keep in a self-hosted Claude Managed Agents Compose stack during one optional experiment. In that setup, anyone who reaches the sign-in service receives an administrator's token. That group includes the sandbox containers if you use Docker Desktop, and machines on your network under some Docker Engine releases before 28.3.3. The service in question is the release's mock sign-in provider, which supplies the single sign-on that the server's console needs.